The use case registry and red lines, the vendor AI review red lines, and the regulatory regimes in scope are the settings teams most often adjust after first setting up the ai-governance-legal plugin from anthropics/claude-for-legal. A quick change needs only a direct edit to the plain text configuration file. To re-interview one part, run `/cold-start-interview --redo <section>`; for a full re-interview, run `/ai-governance-legal:cold-start-interview --redo`; to re-check connections, use the `--check-integrations` flag. The file itself is here:

```
~/.claude/plugins/config/claude-for-legal/ai-governance-legal/CLAUDE.md
```